**Question.** Our CI pipeline pushes custom Agent Skills to `/v1/skills` on every merge. I've been assuming Anthropic's Skill scanner catches anything malicious on the way in. Can I count that as a security gate?

**Answer.** No, that pipeline has no automated content scan in it. Skill content scanning is a Claude Enterprise feature for claude.ai and Claude Cowork, and it doesn't cover the Claude API. Custom Skills uploaded through the Skills API (`/v1/skills`) aren't scanned, and the same is true when someone uploads a Skill from the Claude Console instead of from CI.

For API deployments, rely on two other controls. One is the manual Skill review checklist, an eight-step audit of the Skill's files, scripts, instructions, network calls, credentials and tool use. The other is version pinning.